A parcel-tracking helper written in Go copies Claude's web actions into a small internal struct, runs them, and builds replies from that struct. The struct keeps the action name and its parameters and discards everything else, including one field that the replies need.

The helper uses the browser use tool on the Claude API with Claude Sonnet 5.6, declared as `{"type": "browser_toolset_20260801"}`, and handles the calls itself. In this tool, one field travels in both directions:

```json
"toolset_name": "browser"
```

Claude puts it on each `tool_use` block, the block that requests an action such as `navigate` or `read_page`. The application must echo it on each `tool_result`, the block that reports the outcome in the next `user` message. The fix is to keep the field in the struct and write it onto every result, including those marked `is_error: true`.